**Can `ANTHROPIC_AUTH_TOKEN` still supply my proxy credentials in Claude Code?**

*An old internal guide says Claude Code fills the `Proxy-Authorization` header from `ANTHROPIC_AUTH_TOKEN` or from `apiKeyHelper`. Our proxy isn't seeing that header. What am I doing wrong?*

You're probably following the guide correctly, but the guide is obsolete. Claude Code 1.0.37, released June 30, 2025, removed the ability to set the `Proxy-Authorization` header through either route. The removal covered both the `ANTHROPIC_AUTH_TOKEN` environment variable and `apiKeyHelper`, so swapping one for the other won't bring the header back.

Any instructions that depend on those two mechanisms for `Proxy-Authorization` describe behavior from before 1.0.37. Run `claude --version` to see whether your installation is at or past that release.